Once its opening questions about the user and the connectors are answered, the cold-start-interview skill of Anthropic's privacy-legal plugin records the results in the practice profile, a CLAUDE.md file. It writes two sections, `## Who's using this` and `## Available integrations`, immediately after `## Who we are`. It also updates `## Outputs` so that the work-product header is conditional on the user's role. The skill is part of the claude-for-legal GitHub repository.